**The `/build-zoom-bot` skill in the Zoom plugin for Claude**

Anthropic's GitHub repository `anthropics/knowledge-work-plugins` contains a partner-built Zoom plugin, a Claude plugin for planning, building, and debugging Zoom integrations. The plugin offers several slash workflows, which are explicit commands implemented as skills under its `skills/` directory. One of them is `/build-zoom-bot`, defined at `partner-built/zoom-plugin/skills/build-zoom-bot/SKILL.md`. The file opens with this front matter:

```yaml
---
name: build-zoom-bot
description: Build a Zoom meeting bot, recorder, or real-time media workflow. Use when joining meetings programmatically, processing live media or transcripts, or combining Meeting SDK, RTMS, and backend services.
---
```

The subject of the skill is automation. It applies when software joins a Zoom meeting, captures media, or reacts to live session data.

Five areas make up its scope:

- Bot architecture
- Meeting join strategy
- Real-time media and transcript handling
- Backend orchestration
- Storage, post-processing, and event flow design

For implementation, the skill divides four Zoom components into two tiers. Meeting SDK and RTMS form the core path for a meeting bot. The REST API and Webhooks are conditional additions that come in only when needed: the REST API handles meeting and resource management, and Webhooks deliver asynchronous events. All four appear among the skill's primary references, under the names `meeting-sdk`, `rtms`, `rest-api`, and `webhooks`, alongside a fifth reference called `scribe`.